**`device control aggregate document` in ASM**

`device control aggregate document` is where instrument settings must go in Allotrope Simple Model (ASM) output, per the field classification guide of the instrument-data-to-allotrope skill (Bio-Research plugin). It contains a `device control document` array. The guide lists six fields that belong in device control: `device type`, `device identifier`, `detector wavelength setting`, `compartment temperature`, `sample volume setting` and `flow rate`.

```json
{
  "measurement identifier": "TEST_001",
  "device control aggregate document": {
    "device control document": [{
      "device type": "liquid handler",
      "device identifier": "Pod1"
    }]
  },
  "aspiration volume": {"value": 26, "unit": "μL"}
}
```